# How Claude Tag picks an environment for a Slack channel session

Claude Tag runs each Slack channel session in a sandbox. An environment is an organization-shared cloud environment that adds a setup script, environment variables, and a network access level to that sandbox. Owners can choose environments at several levels, so Claude resolves them in a fixed order when a session starts and uses the first one it finds:

1. The channel's own **Environment** setting
2. A channel rule on the workspace that matches the channel's name
3. The workspace's **Environment** setting
4. A channel rule for all workspaces that matches the channel's name
5. The **Environment** setting on the **Slack** page, which covers the whole organization
6. The organization's default environment

A channel rule assigns an environment to channels whose names match a pattern, such as `inc-*`. Steps 2 and 4 are skipped in conversations that don't use rules, such as Slack Connect channels. They are also skipped when the setting the rule would replace is a self-hosted environment that has been deleted or is limited to some members.

Step 1 has a special case for public code channels, which are Slack channels dedicated to one piece of work. If such a channel has no **Environment** setting of its own, it uses the setting of the channel it was started from.

Step 6 is set outside the Claude Tag admin pages. An Owner chooses the organization's default environment under **Cloud sessions** at `claude.ai/admin-settings/claude-code`, and sessions reach it only when the five earlier steps yield nothing.

One condition overrides the whole list. When a guest is present in a channel and Claude therefore runs with channel-only access, sessions use the standard environment, whatever the channel, rule, workspace, **Slack** page, or organization default specifies.